Suppose Claude Fable 5.1, working in a ferry-timetable app's repository, asks for two files in one response, and one of them was deleted months ago. The Python harness has to answer both requests.

Every `tool_use` block gets a `tool_result` block of its own, linked through `tool_use_id`, and all of them travel in one user message. The missing file still gets a result: an error text in `content` plus `"is_error": True`. Below, `FILES` maps paths to contents.

```python
tool_results = []
for block in response.content:
    if block.type == "tool_use":
        raw_path = block.input.get("path")
        path = raw_path if isinstance(raw_path, str) else ""
        if path in FILES:
            tool_results.append(
                {"type": "tool_result", "tool_use_id": block.id, "content": FILES[path]}
            )
        else:
            tool_results.append(
                {
                    "type": "tool_result",
                    "tool_use_id": block.id,
                    "content": f"File not found: {path}",
                    "is_error": True,
                }
            )
messages.append({"role": "user", "content": tool_results})
```